Three hours into a migration, Felix notices that Claude Code has lost track of which files they were changing. The long conversation was compacted, and compaction drops a lot of detail. He attached a reminder script to the event that sounded right, PostCompact, but the reminder never reached Claude.

Claude Code does have PreCompact and PostCompact hook events, which fire before and after compaction. PostCompact is still the wrong choice for re-injecting context. The hook whose output gets back into the conversation is SessionStart with the `compact` matcher, which runs right after compaction.

Felix moves the reminder there in his settings file. This version lists his uncommitted changes:

```json
{
  "hooks": {
    "SessionStart": [
      {
        "matcher": "compact",
        "hooks": [{ "type": "command", "command": "git status --short" }]
      }
    ]
  }
}
```

The printed list goes into context, so Claude picks up where it left off.